"Zero tokens" is what a wedding-photo captioning service records for every finished album, although the same script shows real numbers while a job is active. The script drops helpers marked `terminated` and reads only one page of results.

Each album is a workflow run in Claude Managed Agents (dynamic workflows, in beta), and its agents work in session threads. The thread list includes archived threads, whose status is `terminated`, so those must be counted. The correct steps:

1. List the session's threads.
2. Pass each response's `next_page` as `page` until `next_page` is `null` or missing (JSON names; some SDKs spell them differently).
3. Keep the threads with the run's `workflow_run_id`, skipping any with no `usage`.
4. Add up the token counts in `usage`.

Summing `list_cost` is a weaker shortcut: the total omits session runtime, and each figure is rounded separately.